**Q: My feature works, but now I need colleagues to sign off on it. Does Thariq Shihipar have any advice for that stage?**

A: He recommends building pitch and explainer artifacts after implementation. In "A field guide to Claude Fable 5: Finding your unknowns" (July 6, 2026), the Anthropic technical staff member calls getting buy-in and approvals one of the most important parts of shipping something. He sees two benefits in these artifacts. They speed up understanding when reviewers start out with the same unknowns, or gaps in knowledge, that the author had. They also speed up approvals when experts want to see that the author accounted for the unknowns and common failure points those experts would have anticipated.